**Comparison: the three review mechanisms in Security Guidance**

The marketplace listing for Security Guidance, a Claude plugin that reviews Claude-generated code for security problems, names three mechanisms. They differ in method and in what they are attached to.

| Mechanism | Attached to | Method |
|---|---|---|
| Warnings | Edits | Pattern-based |
| Diff review | Stop | LLM-powered |
| Commit reviewer | Commits | Agentic |

**Warnings on edits** are the mechanism that the listing describes most fully. A security reminder hook intercepts three of Claude's operations, Write, Edit, and MultiEdit, and looks through the code for dangerous patterns before any change is applied to the file.

**The diff review** runs on Stop and uses a large language model (LLM) to examine the changes.

**The commit reviewer** is described as agentic. The listing says that it catches injection, XSS (cross-site scripting), SSRF (server-side request forgery), hardcoded secrets, and 25+ other vulnerability classes.

Two different counts appear in the listing, and they belong to different statements. The figure "25+" refers to the additional vulnerability classes caught by the commit reviewer. Separately, the listing states that the plugin detects eight major vulnerability categories. Those eight include command injection in GitHub Actions workflows, unsafe `child_process.exec()` calls, usage of `eval()` and `new Function()`, XSS vectors like `dangerouslySetInnerHTML` and `innerHTML`, Python pickle deserialization risks, and `os.system()` command injection.